**Q: Our search for a cheaper Claude model finished after two probes because both passed. Feels too easy. Did we miss anything?**

You found a cheap configuration that passes, but you never measured the quality ceiling. By construction, a model × effort cost walk never fires the expensive corner, so a migration that passes early doesn't learn what the top tier at high effort would have bought. That number is usually wanted once. To get it, run one declared quality-reference cell outside the cost walk and mark it that way in your plan. It can be the top tier at high effort or the frontier tier above your grid at low effort, and a tight budget justifies skipping it.